**Mapping table: from the OAuth values you hold to an `auth` hash (Claude Managed Agents, Ruby SDK)**

You have finished a Slack OAuth flow and now hold a handful of strings. Claude Managed Agents (the `client.beta` namespace in Ruby) stores them as a credential in a vault, the object that keeps credentials for MCP servers. The credential's `auth` hash has `type: "mcp_oauth"`, and each value has one correct depth.

| Value you hold | Key | Lives in | Sample |
|---|---|---|---|
| MCP server address | `mcp_server_url` | `auth` | `"https://mcp.slack.com/mcp"` |
| Access token | `access_token` | `auth` | `"xoxp-..."` |
| Expiry time | `expires_at` | `auth` | `"2026-04-15T00:00:00Z"` |
| OAuth token endpoint | `token_endpoint` | `refresh` | `"https://slack.com/api/oauth.v2.access"` |
| Client ID | `client_id` | `refresh` | `"1234567890.0987654321"` |
| Scopes | `scope` | `refresh` | `"channels:read chat:write"` |
| Refresh token | `refresh_token` | `refresh` | `"xoxe-1-..."` |
| Client authentication method | `type` | `token_endpoint_auth` | `"client_secret_post"` |
| Client secret | `client_secret` | `token_endpoint_auth` | `"abc123..."` |

The `refresh` hash is a key of `auth`, and `token_endpoint_auth` is a key of `refresh`, which makes three levels. Two rows hold URLs that are easy to swap: the MCP server belongs at the top, and the token endpoint one level down. The client ID looks numeric but is written as a string, and both scopes share a single string with a space between them.

```ruby
credential = client.beta.vaults.credentials.create(
  vault.id,
  display_name: "Alice's Slack",
  auth: {
    type: "mcp_oauth",
    mcp_server_url: "https://mcp.slack.com/mcp",
    access_token: "xoxp-...",
    expires_at: "2026-04-15T00:00:00Z",
    refresh: {
      token_endpoint: "https://slack.com/api/oauth.v2.access",
      client_id: "1234567890.0987654321",
      scope: "channels:read chat:write",
      refresh_token: "xoxe-1-...",
      token_endpoint_auth: {type: "client_secret_post", client_secret: "abc123..."}
    }
  }
)
```

A later `credentials.update` call carries the same `type: "mcp_oauth"` in its `auth` hash.